**Claude Desktop home setting**

**Claude Desktop home** is a setting on the Claude for Government Config page that sets Chat, Advanced file analysis, and Cowork in Claude Desktop together. It was added in release 2026.09.16.1 and needs Claude Desktop 1.52386.0 or later. Release 2026.10.21.1 later made a breaking change for cases where a setting enforced at a higher level conflicts with the choice: members on those versions may lose Chat, Advanced file analysis or Cowork after a required relaunch.